A data analyst at a publishing house keeps a table of token totals for every manuscript, recorded when the team used a Claude model released before Claude Opus 4.7. After recounting a few manuscripts on a newer model, she finds that the totals have grown even though not a word has changed, and she suspects a bug.

The difference is expected. Models don't all split text into tokens the same way, and Claude Opus 4.7 and later models can split the same text into up to about 35 percent more tokens than earlier models. A manuscript recorded at 100,000 tokens could now come to as many as about 135,000. Since 35 percent is an approximate upper figure and not a conversion rate, she rebuilds the table with token counting in the Claude API, calling `client.messages.count_tokens()` in Python with the model the team now uses.